**We want Claude Code running in CI against our Google Cloud project, and nobody can click through a wizard there. What's the scripted way?**

Set three environment variables in the shell that starts `claude`, replacing `YOUR-PROJECT-ID` with your Google Cloud project ID:

```bash
export CLAUDE_CODE_USE_VERTEX=1
export CLOUD_ML_REGION=global
export ANTHROPIC_VERTEX_PROJECT_ID=YOUR-PROJECT-ID
```

This points Claude Code at Google Cloud's Agent Platform, formerly Vertex AI (Claude Models on Google Cloud, Google managed), without the login wizard, which suits CI jobs and scripted rollouts. To check it, run `/status`. A missing API provider line means the variables aren't reaching the Claude Code process.